**Q: What goes in a project's CLAUDE.md?**

Anthropic's article "How to scale agentic coding across your engineering organization" names four things that a typical project-level CLAUDE.md file might cover: development environment requirements, testing and code standards, key architectural patterns, and current focus areas. The article offers these as typical contents, not as a required template. CLAUDE.md is the file that gives Claude Code, Anthropic's agentic coding tool, a repository's conventions and project-specific context. The article describes the result as "living documentation" that keeps Claude Code aligned with a team's practices as those practices evolve.